**Does a "reason" count as a comment? The clear prompt on an accepted risk uses that word.**

Yes, it is the same thing under another name. For an accepted risk on an automatic control or an information-only control, the Security posture page in claude.ai swaps two terms in its comment-related refusal messages: "attestation" becomes "accepted risk," and "comment" becomes "reason." The confirmation shown before clearing follows suit and says "reason" where it would otherwise mention the comment.

The advice doesn't change with the vocabulary. A reason that the page no longer shows for your organization means contacting your Anthropic account team, and a reason that couldn't be loaded means reloading the page. Clearing deletes the reason, and that cannot be undone.